# Handover Letter: What the Next Maintainer Should Know About Our Claude Sonnet 5 Service

Hello Priya,

You are inheriting the ticket-tagging and incident-analysis service, so here is what I wish someone had told me about the model behind it, Claude Sonnet 5.

We call it through Microsoft Foundry with the ID `claude-sonnet-5`. If hosting changes, there are six other places to run it: the Claude API, Claude Platform on AWS, Claude Models on Google Cloud (Google managed), Claude Models on Google Cloud (Anthropic managed), Amazon Bedrock, and Amazon Bedrock (bedrock-runtime). The first four of those accept the ID that we already use. The Bedrock pair does not: Amazon Bedrock needs `anthropic.claude-sonnet-5`, and bedrock-runtime needs `global.anthropic.claude-sonnet-5`. People tend to guess that Claude Platform on AWS is prefixed as well, and it is not.

You will find no line in our code that switches thinking on. Claude Sonnet 5 has adaptive thinking enabled by default, which means that the model judges how much thinking a request needs. The `effort` parameter steers that depth, and a level can be picked for each workload, so tagging and incident analysis can be tuned separately. When you prototype on the Claude API or in Claude Code, remember that effort defaults to `high` there.

Put two dates in your calendar notes. The model was released on June 30, 2026, and its status today is Active (legacy). It will not be retired before June 30, 2027. Claude Sonnet 5.6 is the current Sonnet model, so start there when you evaluate a replacement.

Good luck,
Tomás